Request handling, business logic and data access each get their own folder in one example layout for a user-management API:

```
/src
  /controllers    - Request handling logic
  /services       - Business logic layer
  /models         - Data access layer
```

Also under `/src` are `/middleware`, `/routes`, `/utils`, `/config` and `/validators`. Outside it, `/tests` mirrors the src structure, `/docs` holds API documentation and `/migrations` holds database schema migrations. This clean-architecture layout is prescribed by the sample Claude Code REST API prompt in Anthropic's guide "Scaling agentic coding across your organization".